Imagine a Claude API agent history of twenty messages in which the reasoning at message six leaves the context. Cached messages miss from that point forward, while tools and system prompt go on hitting. That pattern is the caching cost of a thinking block that was dropped or cleared. Histories with reasoning placed between tool calls, known as interleaved thinking, can lose more cached content to a strip or a drop.